Suppose a Java service sends a request to Claude without any beta feature, picks a model, and then checks why the response stopped. Each step has a type: `MessageCreateParams` for the request, `Model` for the model, `Message` for the response and `StopReason` for the stop reason. In the Claude API Java SDK these non-beta types, along with the `StructuredMessage*` classes, come from a single package, `com.anthropic.models.messages`.

```java
import com.anthropic.models.messages.*;
```